**`--system-prompt` and `--append-system-prompt` in runner wrappers**

`--system-prompt` and `--append-system-prompt`, when passed by a wrapper on a Claude Code self-hosted runner, supply text that adds to the server's prompt. The notes for Claude Code 2.1.345 (December 10, 2026) reported this as a breaking change made in 2.1.283. A wrapper that needs to replace the server's prompt has to use the flag's `-file` form.